The cowork-plugin-customizer skill in Anthropic's knowledge-work-plugins repository lists three additional resources. `references/mcp-servers.md` holds the MCP discovery workflow, the category-to-keywords mapping and config file locations. `references/search-strategies.md` gives query patterns for knowledge MCPs, used to find tool names and org values. `examples/customized-mcp.json` is an example of a fully configured `.mcp.json`, the default MCP config file of a plugin.